**Q: I turned on web search in a Claude API request and got `stop_reason: "pause_turn"` back. I've never seen that one. Did something break?**

No, the request did not fail. Web search and code execution are server-side tools, which means they run on Anthropic's infrastructure and not in your code. When a request includes them, the Claude API runs its own sampling loop on the server. That loop has an iteration limit, and a response that reaches it comes back with `stop_reason: "pause_turn"`. The turn is unfinished, so your code should not treat that response as the final answer. Append it unchanged to `messages` as an assistant message and send another request, and the server resumes the work.